Prompt cache reads are priced as a share of base input, and the share is set per Claude model:

| Share of base input | Models |
| :---- | :---- |
| 10% | Claude Opus 4.5 |
| 5% | Claude Opus 5.6, Opus 5.5, Sonnet 5.6, Sonnet 5.5 |
| 2.5% | Claude Fable 5.2, Mythos 5.2, Fable 5.1, Mythos 5.1 |

Claude Opus 5.6 is the recommended replacement for Claude Opus 4.5, so that migration halves the percentage.